**A screen-clicking tester stops despite the beta header**

A QA engineer maintains an agent that clicks through a desktop accounting program to test it, using the computer use tool version `computer_20251124`. He changes the model to Claude Opus 5.5 on the Claude API and receives a 400 `invalid_request_error` that starts:

```text
'claude-opus-5-5' does not support tool types: computer_20251124.
```

He suspects a missing beta header, but the header for that tool version is present. The header isn't the issue: a model that doesn't accept a given computer use version returns a 400 even when the request carries that version's beta header. On the Claude API, Claude Opus 5.5 doesn't accept `computer_20251124`.

The request has to name a version that the model accepts. The error message lists the accepted types after `Did you mean one of`. On models that support the computer use toolset, `computer_toolset_20260801` replaces `computer_20251124`, along with further migration changes.